**Transcript, Subtitles or Summary: Three VideoDB Commands Compared**

The VideoDB plugin for Claude has three commands that are easy to confuse. All three accept a YouTube link, a URL or an `m-` id, but they produce different things.

| Command | What it does | Options shown in its usage |
|---|---|---|
| `/transcript` | Gets the transcript of a video or audio file | timestamps, speakers, srt, vtt, "translate to Spanish" |
| `/subtitles` | Burns subtitles into a video | a style, such as "white on black box" or "translate to Spanish" |
| `/summarize` | Summarizes or analyzes a video | key points, chapters, action items, "scene by scene", "editing breakdown" |

```
/videodb:transcript <YouTube link, URL or m- id> [timestamps | speakers | srt | vtt | "translate to Spanish"]
/videodb:subtitles <YouTube link, URL or m- id> [style, e.g. "white on black box" or "translate to Spanish"]
/videodb:summarize <YouTube link, URL or m- id> [key points | chapters | action items | "scene by scene" | "editing breakdown"]
```

The first two overlap most, since both list "translate to Spanish" as an option. They differ in where the words end up. With `/videodb:subtitles` the words are burned into the video itself, and the plugin directs anyone who wants the transcript as text to `/videodb:transcript` instead. The `/videodb:summarize` command serves a different need, which is a condensed or analytical view such as chapters or action items.

A skill named transcribe-video also covers transcription, turning a video or audio file into text. It applies to a YouTube video, podcast, interview, lecture, meeting or call recording, voice note or a file of the user's own.